**Same block type for images and PDFs?**

*I've been referencing uploaded PDFs with `DocumentBlockParam::from_file_id` in the Anthropic Rust SDK. Next up are screenshots. A file ID is a file ID, so I assume the document block covers those as well?*

Images have their own block type. To refer to an image uploaded through the Files API, use `ImageBlockParam::from_file_id` in place of `DocumentBlockParam::from_file_id`. The constructor name is the same on both types, and both identify the file by the ID you got when uploading it with `client.files().upload(upload)`.

So choose by what you uploaded: `DocumentBlockParam::from_file_id` for a document such as a PDF report, and `ImageBlockParam::from_file_id` for an image such as one of your screenshots.